**Stopping a merge until approvals are in**

A pull request can merge with no human review when its approval check is only optional in GitHub. Blocking the merge takes two steps: marking the check as required in GitHub, and enforcing the repository's approval policy. A policy in observe mode is not enforced and only shows what it would decide. Both steps apply to the check named **Claude Approvals**, part of Claude Ship and in public beta on Team and Enterprise plans.